"Eligible" appears twice for requests that pick where Claude inference runs, and only one of the two entries carries a qualifier. The zero data retention entry is subject to restrictions for Covered Models, while the HIPAA entry states no such condition. Both describe calls to `/v1/messages` that use `inference_geo`, which is the only endpoint named as applicable. Together they form the data handling status of data residency on Claude Platform.